**Meaningful error messages in Claude tool functions**

Meaningful error messages are a best practice for tool functions, the Python functions that Claude can call in applications such as those built on Google Cloud's Vertex AI. When a tool call fails, Claude sees the exact error message. It might then call the function again with corrected parameters. After an error like "Location cannot be empty", for example, Claude might retry with a proper location value. The retry is a possibility rather than a guarantee.